Reading, changing or removing one member of a workspace in Go starts from the user's ID. The path /v1/organizations/workspaces/{workspace_id}/members/{user_id} contains a workspace ID too, but it is not the string passed after the context. In the Anthropic Go SDK, the beta methods are `Get` for the GET request, `Update` for the POST and `Remove` for the DELETE, all on `client.Beta.Organization.Workspaces.Members`. Removal yields `*anthropic.BetaOrganizationWorkspaceMemberRemoveResponse`, and the other two yield `*anthropic.BetaWorkspaceMember`.

```go
// query:  anthropic.BetaOrganizationWorkspaceMemberGetParams
// params: anthropic.BetaOrganizationWorkspaceMemberUpdateParams
// body:   anthropic.BetaOrganizationWorkspaceMemberRemoveParams
member, err := client.Beta.Organization.Workspaces.Members.Get(ctx, userID, query)
member, err = client.Beta.Organization.Workspaces.Members.Update(ctx, userID, params)
removed, err := client.Beta.Organization.Workspaces.Members.Remove(ctx, userID, body)
```